Published benchmark scores cover only some of the languages Claude can handle, so a team launching a Claude-based product in several markets needs its own quality measurements. For example, Claude Haiku 5.5 scores 98.1% of its English result in Spanish on Global-MMLU (a 42-language extension of the MMLU test set) but 87.0% in Yoruba. To learn how an application does in every language it offers, the team applies general evaluation methods to each language: it defines success criteria first and then builds evaluations that test output against those criteria.